Workable's plugin on the Claude marketplace carries the tagline "Your AI assistant for Hiring and HR — inside Workable". Its job is to connect an AI assistant directly to Workable. The connection runs through the Workable MCP server, which supplies the tools, or named operations, that the assistant uses to work with recruiting and HR data. The marketplace page, at claude.com/marketplace/plugins/workable, includes an "Add to Claude" link.